A small team running a podcast hosting service prefers to store signing keys with its verification job instead of downloading them on each run. The open question is how the job learns about a key it has never seen.

Either design works with the Access Transparency transparency log (beta, Claude Platform Compliance API). A verifier may fetch the key set on every run, or it may hold the set locally.

The local design has one trigger for refreshing. Each signature line on a checkpoint, the log's signed statement, decodes to bytes that begin with a 4-byte `key_hash` selecting the signing key. When the job meets a `key_hash` it does not hold, it re-reads `GET /v1/compliance/transparency_log/keys`. Any key found there is checked against Anthropic's published key fingerprints, because a key absent from that table is not legitimate, whatever the endpoint returns.